**Worked example: one passenger, one PNR, two RailCore skills**

A passenger holds a PNR for an upcoming Indian Railways journey and wants to follow it from Claude. In the Claude marketplace she finds RailCore under the categories Travel and Trips. The plugin is made by RailCore and shows the developer tier Verified, which means that Anthropic has verified the developer's identity. It promises live answers on train running status, station boards, trains between stations, seats, fares, coach position and PNR status, along with saved trips and alerts.

*Ahead of the journey.* She asks to have her PNR tracked. This is the job of the track-my-trip skill, which tracks the PNR with RailCore so that alerts reach her if its status, its chart or its platform changes. When she later wants to check what she is following, the same skill can list the trips she tracks.

*The evening before.* She writes that she is travelling tomorrow. A statement like that matches the travel-day skill, which is meant for someone who says they are travelling today or tomorrow.

*The morning of departure.* Her question is where her train is. This also falls to travel-day, which helps a passenger on the day of an Indian Railways journey, starting from their PNR.

*Once she has arrived.* With no further need for alerts, she asks to stop tracking the trip, a request that track-my-trip covers.